**Worked example: from one objective to a paused campaign with Adspirer Social Ads**

Suppose a marketer at an online shop has added Adspirer Social Ads, an agent for Meta Ads (Facebook and Instagram) and TikTok Ads, to Claude. The steps below use capabilities described in its Claude marketplace listing, in one possible order.

1. **State the goal in conversation.** The marketer types the listing's example objective, "more purchases under a $30 CPA" (cost per acquisition). No dashboard is needed, since Adspirer turns the sentence into campaigns, ad sets and ads.

2. **Check the tracking.** A cost-per-purchase target depends on purchases being counted correctly, so the marketer asks for a conversion-tracking audit. Adspirer's audits span the Meta Pixel, the Conversions API and the TikTok Pixel, and their stated purpose is to confirm the numbers are real before anyone acts on them.

3. **Study a rival.** The marketer names a competing brand. Adspirer pulls that brand's live Meta and TikTok ads from the public ad libraries, which shows the creative and angles currently running. New concepts can be briefed against them.

4. **Build audiences and copy.** The listing says Adspirer builds and refines targeting with lookalike audiences, custom audiences and retargeting, and that it writes ad copy and primary text.

5. **Review before going live.** The new campaign starts paused, and approval belongs to the marketer.

6. **Let it keep working.** Adspirer stays on the job after launch. According to the listing, it tests ad creative, catches creative fatigue (an ad losing its effect as people see it repeatedly) and refreshes the copy.